A wedding-planning agent on Claude Fable 5.1 adds "Remaining budget: $4,200" to the latest user turn and deletes the stale line on the next request.

Preserved thinking on the Claude API needs the history before replayed `thinking` blocks to stay unchanged. Removing an injected text block, or adding one after the fact, is diagnosed as `reminder_stripped`, `history_block_stripped` or `block_inserted`.

The append-only alternative is a turn-scoped system message: a `role: "system"` message carrying `clear_at: "next_user_message"`, appended after the tool results. This form requires a beta. Without it, put the note in a text block after the `tool_result` blocks. Either way, every earlier copy stays where it was sent, so the regex that strips old budget lines gets deleted.

One model-specific warning applies: on Claude Sonnet 5.5, don't send either form after every tool result.